Before a cleanup script removes anything from a shared server, sysadmin Gareth wants to be asked, though listing files may happen immediately. The Anthropic Python SDK's tool runner covers this when it streams and runs tools eagerly, that is, as soon as each call is written. He holds each `delete_file` call as it appears and asks after the stream ends:

```py
runner = client.beta.messages.tool_runner(
    max_tokens=1024,
    model="claude-sonnet-5-6",
    tools=[list_files, delete_file],
    messages=[{"role": "user", "content": "Clean up the log files in /tmp/demo."}],
    stream=True,
    run_tools_eagerly=True,
)
for stream in runner:
    for event in stream:
        if event.type == "content_block_start" and event.content_block.type == "tool_use":
            if event.content_block.name == "delete_file":
                runner.defer_tool_call(event.content_block)

    held = runner.deferred_tool_calls
    if held and not confirm(held):
        break
```

`confirm` is Gareth's own prompt function. A refusal triggers `break`, which leaves the loop without running the held call. An approval lets the loop body end, and the deletion then runs. Any `list_files` call is never deferred, so it executes during streaming.